**Returning large or authorization-protected files from an MCP tool**

A Model Context Protocol (MCP) tool may need to hand back a file that exceeds what a JSON-RPC message can carry, or one that can only be fetched with authorization. How the tool should return such a file is a design question assigned to the MCP File Uploads Working Group under the heading File Downloads. It is a secondary scope item, and the group's work on uploads comes first.